**There are two Google Cloud options for Claude. Does it matter which one we use when confirming ZDR access?**

It changes who does the confirming. With Claude Models on Google Cloud (Google managed), your Anthropic account team confirms that zero data retention (ZDR) access is on. Amazon Bedrock and Microsoft Foundry work the same way.

With Claude Models on Google Cloud (Anthropic managed), you check it yourself, as you would on the Claude API and Claude Platform on AWS. An organization admin confirms each workspace's retention setting, and you send a test request through the eligible end customers' workspace to a model that your terms cover. On every platform, complete the check before you move eligible traffic.